Registering forty runners for a charity race means filling the same web form again and again: a name box, a comments area, a shirt-size dropdown and a newsletter tick box. The club's volunteer coder wants one browser action that can handle all four kinds of field.

The Claude API's beta browser toolset provides `form_input`, with input type `BetaBrowserFormInputInput`. It sets the value of a form element, which may be an input, a textarea, a select or a checkbox. The kind of value depends on the element. A checkbox takes a boolean. A select takes either an option value or the option's text.

Ticking the newsletter box looks like this:

```json
{ "target": { "type": "ref", "ref": "ref_7" }, "value": true }
```

For the shirt-size dropdown, `value` would carry an option's value or its text, such as `"Medium"`, and the target would be that select's own reference.